Advisors making decisions for clients can draw on an asset manager's research, portfolio construction and asset allocation expertise from inside Claude. One firm that supplies this in Anthropic's Claude for Financial Advisors is Vanguard, whose connector carries information about its model portfolios and its advisor investment solutions. The decisions themselves are made by the advisor, who uses the Vanguard material as an input.